**Q: I've run retention and forecasting work for years. Is it true that Anthropic's Claude Tag analytics setup tells the agent when to decline a forecast?**

Yes. In the deployment that Anthropic's data team described in August 2026, the forecasting skill (a markdown file of instructions for Claude) covers when to refuse because a series is too short or too noisy. It also covers when and how to fit a simple trend, and seasonality assumptions. A separate cohort and retention analysis skill holds standard cohort definitions, the retention curve template reported to leadership, and gotchas that trip up naive implementations, with left-censoring and survivorship given as the examples. Both are among the analytics or runbook skills mounted for Anthropic's Slack data agent.